**Skipping the join when it is too early or already done**

Two conditions stop the Zoom plugin's React component for the Zoom Video SDK (in anthropics/knowledge-work-plugins) from attempting a join: the client is not available yet, or the session has been joined already. When neither holds, the effect waits for `client.join(topic, signature, userName)`, passes the stream from `client.getMediaStream()` to `setStream`, and calls `setIsJoined(true)`. Both conditions are tested in the first line of the join effect, using the `client` and `isJoined` state values.

```typescript
if (!client || isJoined) return;
```